An application security analyst at a travel booking site has two reported bugs in front of her. The checking agent's attack script worked for the first and failed for the second, and she is tempted to close the second as a false alarm.

Anthropic's guide "Using LLMs to secure source code" supports only half of that reading. When a team can sufficiently reproduce its production environment in a sandbox, an isolated test environment, the guide says to prompt the verifier agent to build and execute a reproducible proof of concept (PoC), such as a script or crashing input. If the PoC works, the team can conclude the finding is exploitable, so her first bug is confirmed. The inverse does not hold: failure to produce a working PoC is not proof of a false positive, so the failed script alone doesn't clear the second.